An elevator maintenance firm has a checklist template with "power down" as line one. The engineer adapting it must retire one of the machines that connect Claude to the service log while the others carry on.

For one install of a Claude Enterprise MCP tunnel (one cluster's or host's copy of the tunnel stack), shutdown comes fourth. The order is:

1. Record the certificate authority (CA) fingerprint of every install.
2. Move the CA, if the first Docker Compose host is leaving and added hosts that use its certificate stay.
3. Test a remaining install.
4. Stop the departing install.
5. Revoke its tokens.
6. Revoke its CA if nothing else uses it.
7. Delete its credentials.

The fingerprints from step 1 decide what is safe in step 6, because revoking a CA that another install still uses makes that install's requests fail immediately.